**Every month my reconcile job finds a dozen channels where somebody tweaked Claude's Slack settings manually. I'm tired of chasing them. Any built-in help?**

Use Claude Tag read-only mode. Claude Tag, which is Claude working in your Slack channels, lets the Claude Tag API, claude.ai and Slack all change the same settings, and the most recent change wins. That rule explains why hand edits keep replacing what your job wrote. Read-only mode is the feature meant to stop them.

Keep the reconcile job, however. Read-only mode blocks most manual changes, not all of them, so some differences can still appear. The Claude Tag API, in beta for Claude Enterprise organizations, can also audit the settings, which lets the job go on checking what applies in each channel.